# Lab: hand over from a weather tool to a booking tool in Python

In this lab, a tennis club assistant on the Claude API with `claude-opus-5-6` starts with `get_weather` and moves to `book_court`. It uses mid-conversation tool changes, a beta feature, so the Python SDK call is `client.beta.messages.create` with a `betas` value.

```python
import anthropic

client = anthropic.Anthropic()

tools = [
    {
        "name": "get_weather",
        "description": "Get the current weather for a location.",
        "input_schema": {
            "type": "object",
            "properties": {"location": {"type": "string"}},
            "required": ["location"],
        },
    },
    {
        "name": "book_court",
        "description": "Reserve a court for a time slot.",
        "input_schema": {
            "type": "object",
            "properties": {"slot": {"type": "string"}},
            "required": ["slot"],
        },
        "defer_loading": True,
    },
]

response = client.beta.messages.create(
    model="claude-opus-5-6",
    max_tokens=1024,
    betas=["inline-tools-2026-09-15"],
    tools=tools,
    messages=[
        {"role": "user", "content": "I want the 6 pm slot."},
        {
            "role": "system",
            "content": [
                {
                    "type": "tool_removal",
                    "tool": {"type": "tool_reference", "name": "get_weather"},
                },
                {
                    "type": "tool_addition",
                    "tool": {"type": "tool_reference", "name": "book_court"},
                },
            ],
        },
    ],
)
```

**What to notice.** Both tools are declared from the outset, yet only `get_weather` is offered at first, because `defer_loading` withholds `book_court` until the `tool_addition` block surfaces it. The removal happens by name, in an appended message. `tools` isn't edited and earlier turns remain byte-identical, which is what lets the prompt cache keep hitting.

**Variations to try.**

1. Delete the `defer_loading` line. `book_court` is then on offer from the beginning of the conversation.
2. Later in the conversation, append a `tool_addition` that references `get_weather`. The withdrawn tool is offered again.
3. Change a reference to `reserve_court`, which `tools` never declares. The request returns a 400 error, and on the Claude API `error.details.error_code` reads `tool_reference_unresolved`.